An operations bot for a warehouse asks a supervisor to approve certain actions. Near its spending limit, the bot waits for approval, shows as running after the supervisor clicks yes, then stops again without having written anything. The developer suspects a bug in his status display.

The sequence is valid in Claude Managed Agents (beta, header `managed-agents-2026-04-01`) for a session that has both async tools and a session budget, the hard cap on spend at public list rates. An idle event with `requires_action` can arrive ahead of `budget_reached`. Once the confirmation or tool result is sent, the session can return to `running` with no model request being made, and afterwards go idle with `budget_reached`.

His display should not treat `running` as a promise of new model output. It should wait for the next session-level idle event and read its `stop_reason`.